A data-pipeline tool asks Claude Sonnet 5.5 to write transformation scripts at a very high effort level. The logs show a finished script, followed by the model going back over its work in review rounds nobody requested. Jobs take longer and use more tokens.

This behavior is known. The `effort` parameter governs how much thinking, tool calling, and self-verification the model does. At the `xhigh` and `max` levels, Claude Sonnet 5.5 can start its own rounds of review after it finishes a task, which adds time and tokens.

Anthropic provides a prompt for this case. The developer opens the Prompting Claude Sonnet 5.5 guide, finds the heading "Thoroughness at `xhigh` and `max` effort", and adds the prompt given there to the tool's system prompt. Its purpose is to keep the model's extra work on the task, so the remedy is a system prompt change made at the same effort level.